**How would I check that the right people are in our sensitive Claude Enterprise groups?**

*I'm new to administering claude.ai and was asked for an access review. Where do I start?*

Use the group endpoints of the Admin API, which exist only for Claude Enterprise organizations. Begin by listing your groups and noting three fields for each: `id`, `name`, and `role_ids`. Pick out the groups that carry sensitive roles, then page through the members of each one:

```
GET /v1/organizations/rbac_groups/{rbac_group_id}/members
```

Compare the member emails that come back with the roster in your identity provider, and flag anyone who should no longer be there. Group `GET` requests need an Enterprise Admin API key with the `read:rbac_groups` scope. A key with the read-only `read:org_audit` scope can call them too.